Where a GitHub credential goes in Claude Managed Agents (beta) depends on what it is for. The credential for the GitHub MCP server is stored in a vault, and the PHP session call attaches it with `vaultIDs: [$vault->id]`. The token that goes with a repository mounted into the session is written directly on that repository's entry in `resources`, the one with `'type' => 'github_repository'`, under the key `authorization_token`:

```php
'authorization_token' => 'ghp_your_github_token',
```